**My Claude Code mod draws above the prompt, but only a coworker's mod shows there. Can only one mod use that area?**

No. From Claude Code v2.1.323, every mod that draws in the band, the area above the prompt, gets a row of its own. (Earlier versions had all mods share one drawing.) If another mod's row is visible and yours isn't, three causes are worth checking:

- The tree your `ui.render` hook returns doesn't validate.
- All the rows combined go over a limit, since they share one tree's limits.
- A different mod hides your row or draws over it.

A debug log, which you get by starting the session with `claude --debug`, confirms the first two. Turning off other mods one at a time tests the third.